Step 3 of the international-expansion skill, titled "Cross-functional triggers," belongs to the employment-legal plugin in Anthropic's claude-for-legal GitHub repository. It instructs Claude to handle every function that must be brought into an international hiring project in two parts: state what that function needs to do, and write out the specific questions legal should ask it. A vague referral is not enough. The skill's wording is direct: do not just say "loop in finance," and instead "Draft the ask."